**Q: I've always believed a stricter scorer makes a better eval. Our task tells Claude to give "at least three" examples, and we pass only four or more. Harmless, right?**

No, it penalises the models that follow instructions. Three examples satisfy "at least three", so your grader (the function that turns an output into a score) fails a correct response. Check prompt-grader agreement: the grader should reward what the prompt asks for. Drift also runs the other way, as when the prompt asks for an explanation and the grader looks only at the final number. The check applies to every grader type, whether exact match, unit test, end-state check or LLM judge. Here, pass three or more, or change the prompt if you really want four.